Mei runs developer onboarding at a logistics firm. She has finished three sets of specialized instructions inside a Claude Code plugin and is about to compress each one into an archive to email to new hires. According to the skill-development skill in Anthropic's plugin-dev plugin, that step is unnecessary. Plugin skills need no packaging: they are distributed as part of the plugin, not as separate ZIP files, and users get the skills when they install the plugin.

A skill here is a directory containing a required `SKILL.md` file and optional bundled resources, kept in the plugin's `skills/` directory. Claude Code discovers skills automatically by scanning that directory for subdirectories containing `SKILL.md`. Mei leaves her three skills where they are, and each new hire receives all three by installing the plugin.